An engineering firm has built a Claude plugin meant for its structural team, and the workspace administrator must control who it is for. In the Claude API, an organization-owned Plugin's installation settings say which members it is for, and three beta calls manage them:

```
GET    /v1/organizations/plugins/{plugin_id}/installation_settings
POST   /v1/organizations/plugins/{plugin_id}/installation_settings/{target}
DELETE /v1/organizations/plugins/{plugin_id}/installation_settings/{target}
```

The `GET` lists the settings, most recently created first. The `POST` sets or changes a setting, either for the whole organization or for one RBAC Group. The `DELETE` removes the Plugin's own setting for the whole organization or for one RBAC Group. With the structural engineers in one RBAC Group, the administrator reviews the existing settings and then sets one for that group.